PKCE (Proof Key for Code Exchange), a security extension to OAuth 2.0, is required for some OAuth clients and optional for others, according to the PKCE guide in the partner-built Zoom plugin of anthropics/knowledge-work-plugins. Public clients run client-side and cannot store secrets, so they must use it; the guide's examples are mobile apps, single-page apps (SPAs) and desktop apps. Confidential clients run server-side and can store secrets, so PKCE is optional for them. Backend servers and traditional web apps belong to that group.